**What `jsonschema:"required,description=First number"` produces in Go**

The tag `jsonschema:"required,description=First number"`, placed with `json:"a"` on a field `A int`, yields one property of a tool's `input_schema` in the Claude Go SDK's tool runner (beta), the helper that runs tools for Claude. The property is keyed `a`, typed `integer` and described as "First number", and `a` also appears in the `required` array.

```go
type CalculateSumInput struct {
	A int `json:"a" jsonschema:"required,description=First number"`
	B int `json:"b" jsonschema:"required,description=Second number"`
}
```

The resulting tool definition:

```json
{
  "name": "calculate_sum",
  "description": "Add two numbers together.",
  "input_schema": {
    "type": "object",
    "properties": {
      "a": { "type": "integer", "description": "First number" },
      "b": { "type": "integer", "description": "Second number" }
    },
    "required": ["a", "b"]
  }
}
```